`anthropic-version`, `anthropic-beta` and `anthropic-workspace-id` are the three optional headers of Send Events (`POST /v1/sessions/{session_id}/events`), the beta Claude API endpoint that delivers events to a Managed Agents session. Both `anthropic-version` and `anthropic-workspace-id` take a string, while `anthropic-beta` takes an array of beta names. In curl, the first two can be written this way:

```bash
-H 'anthropic-version: 2026-10-21' \
-H 'anthropic-beta: managed-agents-2026-04-01' \
```